Night staff at a hostel chain type whatever comes up into an assistant: how to split a group booking, what the laundry costs, how to word a reply to a late guest. No finished file comes out of a shift, so the developer cannot say what "passed" would mean.

In Claude Managed Agents, each run is a session, and this one should begin with a `user.message` event. That kickoff suits three cases: the session is conversational, the agent answers a stream of questions or requests, or the run changes records in an outside system, such as tickets, rather than producing an artifact. The hostel assistant matches the first two.

The alternative, `user.define_outcome` with a grading rubric, is the default only when the job is one deliverable. A stream of answers needs no outcome per answer, and a session uses one kickoff or the other, never both.